A junior banker notices that several household-name tech companies come up blank when searched by the names everyone uses. The funding-digest skill in the S&P Global plugin keeps a reference file for this, `references/sector-seeds.md`, which supplies the starting companies for each sector. The file carries warnings and alias notes, because some well-known companies are subsidiaries, have been acquired, or need a specific legal name to resolve in S&P Global's identifier system. The skill tells Claude to pay attention to those notes when seeding a sector. The file also lists `company_id` values for known alias mismatches, cases where the brand name and the name in the data differ. If the brand name fails, Claude is to use the listed `company_id` directly.